**Runbook: replacing a Claude message batch that was submitted with a mistake**

*Situation.* You sent 8,000 product description requests to the Message Batches API, which processes Messages API requests asynchronously as one group called a message batch. Minutes later you notice that the instructions at the top of every request name the wrong brand. A submitted batch cannot be modified, so the fix is to replace it.

1. **Cancel the faulty batch.** A batch that is still in progress cannot be deleted directly, so cancellation comes before removal. Cancellation might not take effect immediately, so poll the batch status until processing has ended.

2. **Delete it.** Substitute the batch's identifier for the placeholder:

```
DELETE /v1/messages/batches/{batch_id}
```

This call is allowed at any point after processing. Batch data has a 29-day retention period, but that period is not a waiting time, and the unwanted batch can go on the day it stops. If the batch had already finished before you spotted the mistake, skip step 1 and send the delete request right away.

3. **Test the corrected request.** Dry run one request shape through the Messages API to catch validation errors before submitting thousands of copies.

4. **Consider prompt caching for the new batch.** All 8,000 requests open with identical instructions, which makes those instructions a shared prompt prefix. Prompt caching can cache that prefix and reduce both cost and latency. Batch requests may run concurrently and in any order, so cache hits are best-effort and some requests may miss.

5. **Submit the replacement.** Give each request a unique, meaningful `custom_id`, because results are not guaranteed to come back in the order you sent them.